**Handling a null `details.content` when reading a flagged message**

Code that reads flagged messages through the Safety Cases API should expect that the text may be missing. When that happens, `details.content` holds `null`, and `details.model` may hold `null` as well. Fall back on your own logs, where you recorded message IDs, to look into the message. To learn whether a copy was never stored (`not_captured`) or Anthropic can't return the stored one (`stored_copy_unavailable`), read `details.content_unavailable_reason.type`.